**Q: Which model for the subagent that does all the reading in a Claude Managed Agents multiagent setup?**

Claude Haiku 5.5 (`claude-haiku-5-5`) is the pick for a reading-heavy worker. Choose Claude Sonnet 5.6 when the worker needs more judgment. Both are smaller current-generation models suited to this role in Managed Agents (beta).

A worker here is a second agent listed in the coordinator's roster, the set of agents that the coordinator may delegate to. Its research tasks are mostly searching, reading and extracting, which use many input tokens with little hard reasoning. You set the model on the worker's own agent definition, and the coordinator keeps its larger model for planning, checking and synthesis.